Every quarter, Tom, an analyst, downloads records from his firm's Meridian system into a spreadsheet and pastes pieces of it into Claude so that his questions have background. He wonders whether that step can be dropped.

According to its Claude marketplace listing, the Meridian AI plugin removes it. The listing says: "Access Meridian data directly from Claude, without spreadsheet exports or copy/pasting context." Because the data is reached from inside Claude, Tom would not need to carry it over by hand.

The listing names five kinds of material that can be queried: deal history, IC decisions, relationships, documents and reports. Tom can compare that list with what he normally exports. If his quarterly questions are about past deals and reports, both are on it. The plugin is added with the "Add to Claude" button on its marketplace page.